"When did we last talk to customers about why they bought?" A marketing team facing that question can keep a standing programme of interviews, arranged by persona, that explores the reasons people buy, expand, renew and leave. Help with running, improving or setting up such a programme comes from `customer-interviews`, a skill in the Kowalah plugin on the Claude marketplace.